**Q: I've used GET and PATCH on the outbound calling countries for a Zoom Phone site. I assume users and the other levels work the same way?**

A: They do. At each Zoom Phone outbound calling level (account, site, user and common area), the `outbound_calling/countries_regions` path has two operations. GET gets that level's outbound calling countries and regions, and PATCH updates them. Only the prefix changes:

```
/phone/outbound_calling/countries_regions
/phone/sites/{siteId}/outbound_calling/countries_regions
/phone/users/{userId}/outbound_calling/countries_regions
/phone/common_areas/{commonAreaId}/outbound_calling/countries_regions
```

The endpoint inventory in the Zoom plugin of Anthropic's knowledge-work-plugins repository shows GET and PATCH on each of these four paths and no other methods.